Proxy impersonation is a threat that the TLS session of a Claude Enterprise MCP tunnel, the encryption from Anthropic to the organization's proxy, doesn't stop. An attacker runs a proxy that Anthropic trusts and reads requests, OAuth tokens included. Three credential sets suffice. A connect token plus a setup token lets the attacker add their own certificate authority (CA). A connect token plus a private key also works, whether the key is the CA's or the server certificate's. Lastly, the claude.ai session of an Owner or Primary Owner is enough alone, since an Owner can create both tokens.